Claude Haiku 5.5 is the model to try for high-volume, latency-sensitive work when its outputs can be checked. Anthropic's GPQA Diamond result shows the tradeoff. At its default `medium` effort, Haiku 5.5 answered with 85% accuracy, while Claude Opus 5.5 and Claude Sonnet 5.5 each reached 91%. Counted per correct answer, Haiku 5.5 cost about a twentieth of what Opus 5.5 cost and about a tenth of what Sonnet 5.5 cost.